A contract review tool sends very long documents to Claude through the Claude API. Its developer built a home-made throttle that counts calls, keeping them to a handful each minute, and he expects that so few calls can never be too much traffic.

Counting calls covers only half of the picture. Claude API rate limits cap two quantities: the maximum number of requests per minute (RPM) and the maximum number of tokens per minute (TPM). Both are set per usage tier, the level on which an organization is automatically placed. A few large documents can stay well within RPM and still exceed TPM.

His throttle should track tokens as well as requests. The Token Counting API (`POST /v1/messages/count_tokens`) counts the tokens in a message before it is sent, and his organization's rate limits are shown at `https://platform.claude.com/spending/rate-limits` in the Claude Console.